**`workflow_run.status_ended` as the gate before archive or delete**

`workflow_run.status_ended` is the event to collect, one per run, before you archive or delete a Claude Managed Agents session (beta) that uses dynamic workflows. It reports that a run, meaning a job the agent spread across threads, has ended. You can wait for each one, or speed things up by asking the agent to stop its runs. Waiting has a catch: a paused run might not end by itself. After the runs have ended, send the archive or delete request when the session is `idle`.